Where should a form put the button that lets a customer request live help from a support agent? One answer names three spots: the top of the form, kept always visible; the start of every complex section; and next to confusing field labels. That advice on placing Zoom co-browsing help buttons comes from the Zoom plugin in the anthropics/knowledge-work-plugins repository, whose Form Completion Assistant use case lists it under the heading "Clear Help Triggers".